# Code review: a documentation-search agent on the Go SDK tool runner

The pull request builds an agent with the Anthropic Go SDK tool runner, which runs the loop between Claude and the team's tools. It wants compaction, meaning old messages replaced by a summary.

```go
runner := client.Beta.Messages.NewToolRunner(tools, anthropic.BetaToolRunnerParams{
	BetaMessageNewParams: anthropic.BetaMessageNewParams{
		Model:      anthropic.ModelClaudeSonnet5_6,
		MaxTokens:  1024,
		Messages:   messages,
		Compaction: compactionConfig, // (1), (2)
	},
})

// later, between turns
runner.Params.MaxTokens = 2048 // (3)
runner.Params.Tools = newTools // (4)
```

**(1) Blocking.** `Compaction` does not belong in a runner's params. The loop sends many requests, and all of them would compact. The runner guards against this: the next `NextMessage()` or `NextStreaming()` call removes the param and returns an error. Delete the field and call `runner.CompactBeforeNextTurn(...)` when you want a compaction.

**(2) Blocking.** Developer-triggered compaction comes with the `compact-2026-09-04` beta, where a compacting request returns a single `compaction` block that replaces the summarized messages. The runner never enables the beta on your behalf. Add this to `BetaMessageNewParams`:

```go
Betas: []anthropic.AnthropicBeta{anthropic.AnthropicBetaCompact2026_09_04},
```

**(3) Fine.** `Params` is exported precisely so values such as `MaxTokens` or `MaxIterations` can be reassigned mid-conversation.

**(4) Blocking.** This runner uses the default message thread, and on a thread neither `Tools` nor `System` may change during a run. If the edit is essential, create the runner with `DisableThread: true` in `anthropic.BetaToolRunnerParams`, next to `BetaMessageNewParams`. Every request will then carry the full history, and changing `Params.Tools` invalidates the prompt cache for the whole conversation. `AddTools` and `RemoveTools` change the model's tools while keeping the cache, and they require the `inline-tools-2026-09-15` beta in `Betas`.